`sent_by_user_id` is a message field in remote session transcripts from the Compliance API, which is available only to Claude Enterprise organizations. On agent-owned sessions, it identifies the user who sent a particular user message, provided that a sender is attributable. In all other cases its value is `null`, and that includes every message whose `role` is `assistant`.